**I inherited code that sets `budget_tokens` for Claude Opus 4.5. What is that, and do newer Claude models work the same way?**

That setting belongs to extended thinking, the thinking mode that Claude Opus 4.5 uses. Extended thinking is the manual mode of earlier models, in which you supply the thinking budget yourself through `budget_tokens`. Claude Opus 4.5 also supports the effort parameter, which defaults to `high` on the Claude API.

The current lineup works differently. Claude Fable 5.2, Claude Opus 5.6, Claude Sonnet 5.6 and Claude Haiku 5.5 use adaptive thinking, where the model decides how much to think and effort steers that decision. Since Claude Opus 4.5 is deprecated and retires on January 22, 2027, review this part of the code when you migrate to Claude Opus 5.6.